**Q: Our streaming client drops the connection on an idle timer that only resets when text arrives. With Claude Opus 5.6 it keeps firing. What changed?**

The timing of thinking summaries changed. With `display: "summarized"`, Claude Opus 5.5 streams each summary during the reasoning. Claude Opus 5.6 returns each summary after the reasoning ends, so no summary text arrives in the meantime. The rest of the response still streams.

The connection isn't silent during that wait. While the model thinks, the API sends an empty `thinking_delta` event about once a second. Reset your idle timeout on any event, including those empty ones, rather than only on text. Also update the client to show users some progress while Claude Opus 5.6 is reasoning.